A birdwatching club's volunteer has a Claude app that names likely species from written descriptions. She wants a first accuracy number, sees patch files and change notes mentioned among the report's inputs, and wonders what to put in them when nothing has been edited.

She can leave them out. An eval built with `/claude-api build-eval` starts with a single variant, `baseline`, the app as it stands. That eval is complete with the two outputs the runner script writes: `results.jsonl` (per-case scores, perf and tags) and `traces/` (per-case transcripts).

`change.md`, `change.patch` and the `<name>.before.<ext>` + `<name>.<ext>` snapshot pairs apply to non-baseline variants. They start to matter when a `v1/` directory is added, by hand or by `/claude-api hillclimb`. Omitting them at that point causes no error, and the report's Harness Changes panel is left empty.